# Troubleshooting Claude Managed Agents in Java: webhooks and environment deletion

These entries apply to Claude Managed Agents (beta) used through the Anthropic Java SDK.

## `unwrap` throws `AnthropicWebhookException`

`client.beta().webhooks().unwrap(...)` verifies an incoming webhook request. It validates the signature and the timestamp and turns the payload into an event, or else it throws this exception. Compare your handler with the expected shape:

```java
import com.anthropic.core.UnwrapWebhookParams;
import com.anthropic.core.http.Headers;

var webhookEvent = client.beta().webhooks().unwrap(UnwrapWebhookParams.builder()
    .body(rawBody) // as received
    .headers(Headers.builder().putAll(requestHeaders).build()) // Map<String, List<String>>
    .build());
```

Three inputs deserve a check:

1. **The body.** If your handler parsed the payload and wrote it back out, `rawBody` is no longer what arrived. Pass the original request body, never a re-serialized copy.
2. **The secret.** A client created with `AnthropicOkHttpClient.fromEnv()` looks for the signing secret in `ANTHROPIC_WEBHOOK_SIGNING_KEY`. Confirm that the variable is set in the process that runs the handler.
3. **The headers.** They go into `Headers.builder().putAll(...)` as a `Map<String, List<String>>` built from the incoming request.

## An environment cannot be deleted

An environment is the configuration that sessions point to by ID. The call `client.beta().environments().delete(environment.id())` is allowed only if no sessions reference the environment, so look for sessions that still do. Sessions that are no longer wanted can be removed individually:

```java
client.beta().sessions().delete(session.id());
```

When those sessions have to keep running, archiving is the alternative. It leaves the environment read-only while existing sessions continue:

```java
client.beta().environments().archive(environment.id());
```